A complete action file for Anthropic's email-agent demo reports success or failure clearly, handles errors in its handler function, and has a parameter schema containing all required fields. Its config, the exported metadata object, reflects the particular user and avoids being generic, and its types are imported from "../types". This checklist applies at the step where Claude creates the file with the Write tool, as set out by the action-creator skill in the claude-agent-sdk-demos repository. The file's two exports are declared as follows:

```typescript
export const config: ActionTemplate = { /* metadata and parameterSchema */ };

export async function handler(
  params: Record<string, any>,
  context: ActionContext
): Promise<ActionResult> { /* try-catch, return result */ }
```